`No project document found with the provided id, or it has already been deleted.` is what `DELETE /v1/compliance/apps/projects/documents/{document_id}` returns, as a 404 `not_found_error`, when the Claude Compliance API finds no such document. The document content and metadata endpoints send a shorter form, `No project document found with the provided id.` Both mean that the ID does not exist or has been deleted, and both apply to text project documents (`claude_proj_doc_...`), not to project files.